**Why an unrecognized computer toolset config key is refused**

A configuration key that matches no member tool of `computer_toolset_20260801` is rejected by the Claude Messages API. The reason is that the set of fields already covers every member of this toolset version, so nothing valid lies outside it. Leaving a real member out is treated differently: that tool's defaults simply apply. Both behaviors belong to the `ComputerToolsetConfigs` object, which accepts every member name as a key.